# Briefing: From Guidance to Valuation to Rating

**Subject:** Steps 8, 10 and 11 of the earnings update workflow in the earnings-analysis skill, earnings-reviewer plugin, Anthropic's financial-services repository.

**Status of the output:** The repository describes its agents' output as draft analyst work product for review by a qualified professional. Nothing in it is investment advice.

**Guidance (Step 8).** Guidance is a company's forecast of its own results. If the company issued it, the skill tells Claude to measure the new figures against the previous guidance and against both internal and Street estimates. Claude also judges credibility, looking at whether the company has a record of sandbagging (setting a low bar) or of beating, and identifies the key assumptions underneath. If the company issued none, the absence must be noted explicitly, and Claude provides an independent outlook drawn from the results and commentary.

**Valuation (Step 10).** Working from updated estimates, the skill sets four tasks:

1. Recalculate the discounted cash flow (DCF) model using the updated cash flows.
2. Update comparable company multiples, on the condition that the peer group has reported.
3. Determine a new fair value.
4. Decide whether the price target changes.

**Rating (Step 11).** Guidance matters again here, because both rating-change cases pair it with results. An upgrade is worth considering when results are significantly better than expected and guidance is raised. A downgrade is worth considering when results are significantly worse and guidance is cut. Inline or mixed results usually mean that the rating is maintained.

**Other inputs to the rating.** The skill also weighs the stock's reaction (up, down or flat), whether the shares look expensive or cheap relative to the new estimates, and whether the asymmetry between risk and reward has shifted.